# Design Note: Why Claude Code Is an Agent Rather Than a Chat Window

**The limitation.** Most AI assistants accept text and return text, and the exchange ends there.

**The mechanism that changes it.** Tools are the backbone of how agents work. With tools, Claude Code can determine when to execute code in order to move closer to finishing a task. The division of labor shows up when Claude Code gathers context for a prompt. It interacts with the model, and the model's response is either ordinary text or a tool call. A tool call is a request that Claude Code itself can execute.

**The constraint that follows.** Working this way brings in a lot of material. The context window determines how much Claude can store and reference, and it has to hold more than the conversation: file contents and command outputs occupy it too, along with other material. For that reason Claude Code manages the window during a session.

**The assembled design.** Four pieces operate together in the terminal:

- an agentic loop that gathers context, acts and verifies
- a managed context window
- tools
- permissions that the user can configure

**The result.** Claude Code can read a codebase, take action and verify the work it has done. Those abilities are what set it fundamentally apart from a chat window.